A meeting-notes product has a Claude workspace on Legacy Zero Data Retention (ZDR). Its developer activated a Google Cloud Storage bucket and wonders whether linking the bucket by script only adds a storage location or changes the workspace's arrangement.

It changes the arrangement. Customer-owned storage belongs to Enterprise Frontier Safeguards (EFS, beta), and attaching your bucket through the Admin API to a Legacy ZDR workspace moves that workspace to EFS. The attach is a `POST /v1/organizations/workspaces/{workspace_id}` request that sets `inference_data_privacy.safeguards_storage` to type `external` with the bucket's `id`.

The move can be refused. When the request fails and its `message` says the workspace can't move to your own storage, the developer creates a workspace with the bucket already attached, by sending the same `inference_data_privacy` settings in a Create Workspace request.